A formal review queue, configurable flags and lighter-touch supervision are the three choices a professor has when configuring Anthropic's legal-clinic plugin for a law school clinic. Picking one of them sets the clinic's supervision style. The choice is made during the cold-start interview, run by the cold-start-interview skill in the claude-for-legal repository, which treats it as the key decision of setup.